A freelance developer sees that a container was created for his agent session, yet the agent never answers. The server log looks fine, so he wants to know what runs inside the container and where it writes its output.

In the anthropics/claude-quickstarts Daytona demo, the program inside each Daytona sandbox is `sandbox_runner.py`. It decodes the sessions token, a credential scoped to that one session, from the `ANTHROPIC_WORK_SECRET` variable, builds the client with that token and calls `handle_item()`. Its own log is `/tmp/runner.log` inside the Daytona sandbox, which is the file he should open.

The script is an identical copy of the runner in the repository's `modal/` demo, and the README in that directory explains what the runner does and how to customize its tools.